**Which model ID to write, and why an alias may give an older model**

A team that already names models by their Claude API IDs can reuse those exact IDs after pointing Claude Code at Claude Platform on AWS (Anthropic's API reached with AWS authentication), because both share one set of model IDs. Someone who selects a model by a short name and finds it behind the newest release is seeing alias resolution at work. Aliases like `opus` map to defaults built into Claude Code for Claude Platform on AWS, and those defaults may trail what was most recently released.